A service shows zero traffic, a spike keeps recurring, or someone wants a health check or a look at trends. In each case the underlying question is whether the service is down, healthy, or deteriorating. The Rootly plugin for Claude answers it using errors, latency, traffic, and the baselines for those signals, and the skill responsible is service-health.